`response.stop_reason == "pause_turn"` is the Python SDK test for a Claude API turn that the server-side tool loop paused. When it is true, the code calls `client.messages.create` again with identical `tools`, appending the paused content as an assistant message.

```python
client = anthropic.Anthropic()
user_message = {"role": "user", "content": "Search for recent quantum computing breakthroughs"}
tools = [{"type": "web_search_20250305", "name": "web_search", "max_uses": 10}]

response = client.messages.create(
    model="claude-opus-5-6",
    max_tokens=4096,
    messages=[user_message],
    tools=tools,
)

if response.stop_reason == "pause_turn":
    continuation = client.messages.create(
        model="claude-opus-5-6",
        max_tokens=4096,
        messages=[user_message, {"role": "assistant", "content": response.content}],
        tools=tools,
    )
```